Librarians queue jobs that have Claude write annotated bibliographies, and the queue shows "done" or "needs attention". The developer is unsure which label to give a reply that offers no way to continue.

With Resumable Messages enabled (beta, header `resumption-2026-10-08`), every response has `stop_details`, and a resumable one carries a token of type `available`. When that token is missing, `stop_reason` tells the cases apart.

A value such as `end_turn` means that the turn ends, which fits "done". The values `max_tokens`, `server_timeout` and `pause_turn` mean that `stop_details.resumption` has another type, such as `unavailable`, so those jobs fit "needs attention". `model_context_window_exceeded` is one more value to check for when a response has no token. The reasons `tool_use`, `refusal` and `schema_enforcement_failed` each have separate handling of their own.